**Gentle, Neutral and Firm: Comparing the Three Reminder Tones in invoice-chase**

The invoice-chase skill in Anthropic's Small Business plugin writes overdue-invoice emails in one of three tones. The tone depends on the customer's score, a label derived from payment history. The table shows how the tones differ.

| | Gentle | Neutral | Firm |
|---|---|---|---|
| Customer score | `good-payer` | `occasionally-late` | `repeat-late` |
| Character | Friendly, assumes oversight, opens with grace | Professional and factual, with no judgment | Direct, states a deadline, no warmth, no accusation |
| Addition to the body | One acknowledgment sentence | None, facts only | One deadline sentence |
| Sample addition | "I know things get busy" | Not applicable | "Please remit by [date]" |

Each tone also has its own subject line template. Bracketed items are placeholders for the invoice number, the amount and the days overdue.

```
Gentle:  Quick reminder: Invoice #[N] for $[amount]
Neutral: Following up: Invoice #[N] — $[amount] past due
Firm:    Past due notice: Invoice #[N] — $[amount] ([X] days overdue)
```

All three templates carry the invoice number and the amount. The Gentle line leaves out the words "past due", the Neutral line ends with them, and the Firm line opens with them and is the only one that counts the days overdue.

The core of the body stays constant across tones. Every reminder gives the invoice number or numbers, the total amount due, the original due date, the days overdue, and a payment link or instructions. A customer scored `good-payer` therefore receives the same categories of information as one scored `repeat-late`. The limit on requests is also shared: each email has one call to action and never two.